Halfway through a long session, a kitchen-remodeling estimator built on Claude Opus 5.6 (`claude-opus-5-6`) starts failing with a 400 error. The developer spots a pattern: it happens after a customer corrects a room measurement. The app handles corrections by rewriting the customer's old message in the stored history, then resending the whole conversation, including the blocks holding the model's reasoning.

Those are thinking blocks, and adaptive thinking is always on for Claude Opus 5.6. Editing earlier turns of a conversation can return a 400 error when thinking blocks are sent back, which matches the estimator's symptom.

The Claude Platform guide "Preserved thinking" explains why this happens, at https://platform.claude.com/docs/en/build-with-claude/preserved-thinking. The developer should read it before redesigning how the estimator records a corrected measurement, since the in-place rewrite of an earlier turn is the step to examine.